A rule written for spiffe-helper's identity may not fit an application that fetches its own token. When an Idira Secure Workload Access (SWA) workload gives the Anthropic SDK a token provider, meaning a function that obtains the JWT-SVID identity token from the SWA Agent, spiffe-helper is no longer the one requesting the token. The identity that the Workload Identity Federation rule must match for Claude API access is then the workload's own, which can differ from spiffe-helper's. Set the rule's `subject_prefix` to the workload's SPIFFE ID.